**Q: Need Claude Mythos 5.1 driving a browser, must stay on Microsoft Foundry. Possible?**

Yes, provided you use Microsoft Foundry (hosted on Anthropic). Foundry has two hostings, and they support different models for the beta browser and computer use SDK toolsets, the Python and TypeScript classes that connect Claude to a browser or desktop through the Messages API. The Anthropic-hosted option lists Claude Mythos 5.2, 5.1 and 5, Claude Fable 5.2, 5.1 and 5, and Claude Opus 5.6 among its 14 models. Microsoft Foundry (hosted on Azure) lists no Mythos model, no Fable model and not Claude Opus 5.6, so any of those choices points you to the Anthropic hosting.